**Q: Does Ask Claude in the Claude for Government admin portal actually know anything about my org, or should I paste my settings into each question?**

It already has the basics. Ask Claude, the panel where administrators question Claude, draws on two things: Anthropic's documentation and your deployment's data. For every administrator, each question is accompanied by your role, the name of the organization that you have open, and that organization's saved settings.

Some setting contents are held back. For a list or free text typed into a setting, Claude gets only how much is saved, such as "2 hosts". Tokens, keys, and values that the portal masks aren't given to Claude at all.